**Q: I'm drawing a tree of agents from saved session data, and some subagents were launched by other subagents. How do I link a child to its parent in the Claude Agent SDK for TypeScript?**

Use `parent_agent_id`. Version 0.3.202 of the TypeScript SDK added this field to subagent session messages for building depth-2+ agent trees from disk-persisted metadata. Be aware that deep trees stopped being the default later on: 0.3.217 lowered the depth cap from 5 to 1, so subagents no longer spawned nested subagents unless `CLAUDE_CODE_MAX_SUBAGENT_SPAWN_DEPTH` was set to allow deeper nesting.